Travelers who want to find a hotel and book it for an upcoming trip have an option among the plugins in the Claude marketplace on claude.com. That option handles both searching for hotels and making the booking, and its listing says there is no charge to use it. The plugin goes by the name FlyBest Hotels — AI Travel Booking.